**Showing a Claude dashboard to coworkers who lack the connector**

An editor may share a Claude Data dashboard with colleagues who don't have the connector it draws from. Whether those colleagues in the organization can see results through the sharing editor's connection depends on Live sharing, a beta setting for Team and Enterprise plans. A prompt asking viewers to connect the data source on their own is what they get once an admin has turned that setting off.